`get_trial_details` is one of the tools offered by the clinical trials MCP server, a required prerequisite of the clinical-trial-protocol-skill in Anthropic's life-sciences repository. It takes a trial's `nct_id`, an identifier such as "NCT04267848", and gets comprehensive details for that specific trial. The returned information includes the eligibility criteria, outcomes, study design and contact information.